Farid joined a mobile team in the autumn and is working through the onboarding notes a colleague wrote months earlier. One step tells him to use a Claude Code capability that he cannot find anywhere in his fresh install, and he suspects he set something up wrong.

The step refers to ultraplan, and his install is fine. Claude Code 2.1.222, released on August 4, 2026, removed the ultraplan feature. The notes were written before that release.

Farid can confirm which version he has from his terminal:

```
claude --version
```

A result of 2.1.222 or later means his version comes after the removal. The thing to fix is the onboarding notes, which should drop the ultraplan step.